A server lost power halfway through Ravi's refactoring task, and four minutes later the task still had not moved to another machine. He messaged the infrastructure team to ask whether it was gone.

The delay is within normal behavior for Claude Code self-hosted environments, in public beta on Team and Enterprise plans and off by default. Anthropic's control plane places each session on the environment's queue. A runner, the process on your host, claims it when it has free capacity and holds a lease. It clones the repository and spawns a child Claude Code process, which streams events over HTTPS. Meanwhile every runner poll refreshes the lease and doubles as the heartbeat.

When polling stops, the lease lapses after about 60 seconds. The server can then take a few minutes, sometimes longer, to requeue the session for another runner.